# Decision guide: choosing a stopgap when every Auto mode turn fails

Use this guide when Claude Desktop on third-party (3P) fails on Auto mode turns because the LLM gateway, or its provider, rejects requests for the provider's Auto mode review. Each option is a bridge until the gateway meets the review's requirements.

**Option A: disable server-side checks only.** Set `inferenceGatewayAutoModeServerChecks` to `false`. Choose this while the built-in safety check still exists, because it stops working once that check ends.

**Option B: have users open new sessions in Manual mode.** This has four gaps:

* In the Claude tab on Claude Desktop 19.28495.1 or later, **Manual** mode also requests the review, so it may not help.
* Once the built-in safety check has ended, new **Manual** sessions request the review whenever Claude can act in a browser or the preview pane.
* Flipping a Code session to **Manual** after its turns have failed may change nothing, since that session goes on sending the review's `anthropic-beta` value.
* **Plan** mode is no substitute. As long as Auto mode is available, Code sessions in **Plan** mode ask for the review, and Claude can move into **Plan** mode by itself.

**Option C: turn off both settings.** Switch off **Allow Auto mode** (`autoModeEnabled`) together with **Server-side Auto mode checks**, then have users quit Claude Desktop and reopen it. The cost is that Auto mode disappears from both tabs, Code and Claude.

**Choosing.** Option A fits while the built-in safety check is still in place. Option B fits new Code sessions that avoid the gaps listed above. Option C is the one that stops the failures even after the built-in safety check ends.